A software engineer works at a company on a HIPAA-ready Claude Enterprise plan. He runs Claude's coding tool on his own machine and wants to know which models he may pick while staying within the agreement his employer has with Anthropic.

Anthropic's changelog answers this. Under HIPAA coverage for local Claude Code and Claude Cowork, members can use Covered Models under Anthropic's business associate agreement (BAA), and Anthropic names Claude Fable 5 as one such model. The coverage does not depend on zero data retention.

It does depend on setup and on where the tool runs. His company must request the HIPAA configuration from its Anthropic account team, and its Primary Owner must apply it. He must use Claude Code or Cowork in local mode, on Anthropic's stated conditions, since cloud sessions and IDE extensions aren't covered.